# Code review: a reporting agent that can write to production

**The change.** A TypeScript Claude Agent SDK script answers reporting questions against Postgres through DBHub, an MCP (Model Context Protocol) server for databases. The `query()` options read:

```typescript
const options = {
  mcpServers: {
    postgres: {
      command: "npx",
      args: ["-y", "@bytebase/dbhub", "--config", "dbhub.toml"]
    }
  },
  allowedTools: ["mcp__postgres__execute_sql"]
};
```

The submitted `dbhub.toml` reads:

```toml
[[sources]]
id = "production"
dsn = "${DATABASE_URL}"

[[tools]]
name = "execute_sql"
source = "production"
```

**Comment on the TypeScript: approved.** The server starts through `npx` and receives `--config dbhub.toml`, so no connection string is passed directly in the arguments. The allow list names `mcp__postgres__execute_sql`, the tool this agent uses to run its queries.

**Comment on the TOML: blocking.** Nothing here restricts `execute_sql`. DBHub runs whatever statement the agent emits through that tool, and writes are no exception. The entry in `allowedTools` auto-approves calls to the tool, while the limit on which kinds of SQL get through is set in DBHub's configuration file. A reporting agent only needs to read, so the `[[tools]]` block needs `readonly = true`.

**Corrected file**, kept next to the script:

```toml
[[sources]]
id = "production"
dsn = "${DATABASE_URL}"

[[tools]]
name = "execute_sql"
source = "production"
readonly = true
```

After this edit, `INSERT`, `UPDATE`, `DELETE` and DDL statements are refused by DBHub. Should the agent produce a write anyway, the data cannot be modified. The `source = "production"` value matches the `id` in the `[[sources]]` block, and the TypeScript options need no change.